# Diagnosing a quiet Claude in Slack (Claude Tag)

When Claude stops answering in a thread or channel, work through these recent changes. A session here means Claude Tag's record of one conversation's work.

**Was the thread's opening message deleted?** That ends Claude's work in the thread. The session closes and is archived with its transcript, the deleted message included. Fix: start a new thread.

**Did someone run `/remove @Claude`?** Claude no longer responds in the channel. Missing scheduled posts have the same cause, because the channel's routines still fire but can't post there. Fix: add Claude back. Nothing was deleted, so memory, routines, and past sessions are picked up again.

**Has your organization set a retention period?** On the Enterprise plan, **Retention period for Claude Tag sessions** deletes inactive sessions. An old thread, or a channel with **Respond automatically** on, may then wait for a mention. Fix: mention Claude. Related effects to check:

- Personal connectors may need to be allowed in the channel again by their members.
- A paused routine that ran in the deleted session may have to be set up afresh.
- Unpushed work on a self-hosted runner can be lost.

**Was the channel switched from public to private?** This doesn't explain the silence, since Claude keeps responding after that change. What does change is that Claude archives the channel's earlier sessions. No data is deleted, the channel keeps its notes, and workspace notes that Claude saved during the public period are still shared.